What a blocked user reads comes from two authors. The organization's AI security server writes the per-request reason, and administrators write the standing text that follows it, such as a contact or a place to ask for an exception; if they wrote none, a built-in default tells the user to contact them. The reason is carried in the `deny_reason` field of a deny verdict in Inference hooks for Claude Enterprise. Letting a request through takes the other kind of verdict:

```json
{"action": "allow"}
```